`/usage-credits`, `/upgrade` and `/model` can each end a Claude Code usage-limit wait early. When you finish adding usage credits with `/usage-credits`, sign back in after `/upgrade`, or switch models with `/model` while Claude Code (v2.1.234 or later) waits for a claude.ai limit to reset, it checks whether usage is available and continues right away if so. No check follows an upgrade or purchase you make on your own in a browser. Under `opusplan` and other model settings that run plan mode on a different model, Claude Code waits for the reset instead.